Starting a run of a GitHub-connected agent on Claude Managed Agents (beta) from Java draws on four stored values: the agent's ID, the agent's version, an environment ID and the ID of a vault with the MCP credentials. The first two are combined in `BetaManagedAgentsAgentParams`, and an async tools setting is passed alongside. Everything is then submitted through the Anthropic Java SDK's `client.beta().sessions().create(...)`.

```java
var agentRef = BetaManagedAgentsAgentParams.builder()
    .id(agent.id())
    .version(agent.version())
    .build();

var session = client.beta().sessions().create(SessionCreateParams.builder()
    .agent(agentRef)
    .environmentId(environment.id())
    .asyncTools(BetaManagedAgentsSessionAsyncToolsEnabledParams.builder().build())
    .addVaultId(vault.id())
    .build());
```